**Validation fails on the effective-settings response**

*My schema requires `organization_id` to start with `org_`. It passes on Activity Feed records, then rejects the Compliance API's effective-settings response. Malformed data?*

The data is fine, and the schema is too strict for that endpoint. In the effective-settings response, `organization_id` is a bare UUID, identical to the organization's `uuid` from List organizations (for example `91012d09-e48b-438e-a489-1bebfd8fa6f9`). The `org_`-prefixed form of `organization_id` is what Activity Feed, chat, and project records carry.

Give the settings response its own rule and match its `organization_id` to `uuid`. That endpoint reports on one organization at a time, returning the data-privacy, security, and capability settings that are actually in force there.